**Debate practice simulator (Claude artifact)**

A debate practice simulator is an interactive tool that Claude can build as an artifact. Claude takes the position a person plans to defend and researches the strongest viewpoints against it. It then turns that research into a practice environment in which the person defends their arguments against a challenging opponent and receives immediate feedback on their responses.